The charter of the MCP Agents Interest Group leaves two matters open. It does not predetermine where inference or agent loops run. Nor does it fix whether a particular capability belongs in Tasks, in an Agents Extension, or in existing primitives of the Model Context Protocol (MCP). The group evaluates both questions through its discussions.